# The client as a participant in the event stream

Anthropic runs the agent loop in Claude Managed Agents, yet the application that starts a session (one run of an agent) still has duties while events arrive. These duties fall into three groups: responding, recording and leaving.

Responding comes first because the work can depend on it. A tool-use event whose `evaluated_permission` is `ask` describes a call that is paused, and the pause never expires by itself. The client therefore sends `user.tool_confirmation` for each such event at the moment it arrives. Custom tools also involve the client: each time the agent calls one, an `agent.custom_tool_use` event appears, and the runtime code must handle it.

Recording concerns usage, which lands on `span.model_request_end`. A client that keeps usage totals reads them from that event.

Leaving is governed by two conditions. The first is `session.status_terminated`, which ends the loop outright. The second is `session.status_idle`, but only after a look at its `stop_reason`. When the reason is `requires_action`, the client stays and continues reading; for all other values it exits. One of those values, `budget_reached`, is not terminal, so exiting the loop does not always mean that the session is over.

| Event | Client's duty |
|---|---|
| tool-use event with `ask` | send `user.tool_confirmation` |
| `agent.custom_tool_use` | handle the call |
| `span.model_request_end` | read usage |
| `session.status_idle`, `requires_action` | keep reading |
| `session.status_idle`, other `stop_reason` | break |
| `session.status_terminated` | break |